# Dependency audit: what each Bedrock project forgot

Six repositories were prepared to call Claude in Amazon Bedrock through the `bedrock-mantle` endpoint. An audit compared their dependencies with what the Anthropic SDK needs in each language.

| Project | Found | Missing |
| --- | --- | --- |
| Java (Maven) | `anthropic-java` | `anthropic-java-bedrock` |
| PHP | `anthropic-ai/sdk` | `aws/aws-sdk-php` |
| Ruby | `anthropic` | `aws-sdk-core` |
| Rust | `anthropic` crate, no features | `bedrock` feature, and `tokio` with `macros,rt-multi-thread` |
| TypeScript | No Bedrock package | `@anthropic-ai/bedrock-sdk` |
| C# | No Bedrock package | `Anthropic.Bedrock` |

**Fixes.** The Maven project lists both artifacts under `groupId` `com.anthropic` at version 3.27.0. PHP is settled by `composer require anthropic-ai/sdk aws/aws-sdk-php`, and Ruby by `bundle add aws-sdk-core`. TypeScript runs `npm install @anthropic-ai/bedrock-sdk` to get the `AnthropicBedrockMantle` export. C# runs `dotnet add package Anthropic.Bedrock`, then adds `using Anthropic.Bedrock;` and `using Anthropic.Models.Messages;`.

**The reference project.** A seventh repository, in Go, passed. It imports both `github.com/anthropics/anthropic-sdk-go/v2` and `github.com/anthropics/anthropic-sdk-go/v2/bedrock`, and it handles the error from the client constructor before calling `client.Messages.New`:

```go
client, err := bedrock.NewMantleClient(
	context.Background(),
	bedrock.MantleClientConfig{AWSRegion: "us-east-1"},
)
if err != nil {
	panic(err)
}

message, err := client.Messages.New(context.Background(), anthropic.MessageNewParams{
	Model:     "anthropic.claude-opus-5-5",
	MaxTokens: 1024,
	Messages: []anthropic.MessageParam{
		anthropic.NewUserMessage(anthropic.NewTextBlock("Hello, Claude")),
	},
})
```